HubSpot, Clay, and Zapier each have a partner statement in Anthropic's announcement of new Claude for Small Business workflows and integrations. With HubSpot, the statement says, every new lead gets answered, followed up, and logged to the CRM. Clay is said to find prospects, score them against the business's best customers, and say what to lead with, while "The owner decides who hears from them." The Zapier statement says owners can connect the apps they already use, including ones without a native connector.